**Q: I hit Esc in Claude Code just to interrupt a reply, and now I see `the watch was cancelled`. I thought Esc was harmless?**

Usually `Esc` does end a watch, the ongoing work Claude does on your pull request after `/ship`'s review or `/steward`. Pressing `Esc` or `Ctrl+C`, whether at the prompt or while Claude is busy, cancels it, and so does stopping the task from `/tasks`. The `Stopped watching` line then gives `the watch was cancelled` as the reason. Versions before v2.1.331 word it as `its check-in was cancelled`, since Claude's messages refer to its work on the pull request as a check-in. One exception: an `Esc` that merely dismisses the `/tasks` list doesn't touch the watch.